The Aura plugin's Claude marketplace listing describes five things it enables users to do. They can search company databases, analyze employee headcount trends, track hiring and attrition rates, explore corporate structures, and benchmark workforce metrics across industries. Attrition here means the rate at which employees leave a company. These capabilities are the listing's own description of Aura, which carries the label "Company intelligence & workforce analytics."